Crime, earthquake, fire, flood, hail, lightning and wind are the seven kinds of risk with a dedicated `hazard-` tool in Cotality's MCP server for Claude. The names are `hazard-get_crime_risk`, `hazard-get_earthquake_risk`, `hazard-get_fire_risk`, `hazard-get_flood_risk`, `hazard-get_hail_risk`, `hazard-get_lightning_risk` and `hazard-get_wind_risk`. Adding `hazard-get_building_data` for building data and `hazard-get_geocode` for a geocode brings the `hazard-` group to nine tools, the largest group in Cotality's Claude marketplace listing.